`multiagent_20261001` is the `type` value of the `multiagent` configuration that a Claude Managed Agents agent uses for dynamic workflows, the feature that runs many agents in phases as a background workflow run. Adding a `workflows` entry of type `enabled` turns the feature on for that agent:

```json
{
  "multiagent": {
    "type": "multiagent_20261001",
    "workflows": {"type": "enabled"}
  }
}
```

The configuration is paired with a line in the agent's system prompt, and that line states when the agent should start a workflow run.